**Q: My understanding is that Quillit lets you both drill into one insight and see everything across all interviews. Have I got that right?**

A: Yes, and Anthropic's case study names a Claude-powered feature for each. Quillit, Civicom's product for qualitative market researchers, uses Claude for conversation threading, which allows researchers to explore specific insights. It also uses Claude for a research overview, which provides a bird's-eye view of all research questions and responses across all interviews. The case study says that this approach, together with transcript summaries, data querying and citations, allows researchers to gain deeper insights in significantly less time.